**Leaked connect token and a revoked CA on our MCP tunnel: which do we fix first?**

*Rough day. On our Claude Enterprise MCP tunnel, a connect token leaked, and while checking the tunnel's page the Owner saw that our certificate authority had been revoked. My instinct is to fix the CA first since calls are failing.*

Reverse that order. With the leaked token revoked, deploy the new connect tokens first, and replace the revoked certificate authority (CA) afterward. The Owner creates a token under **Connect tokens** for each cluster or host that used the leaked one, and the engineer who runs the tunnel stack deploys them. The engineer then replaces the CA. Expect calls to keep failing until that replacement is done. Never add a CA again if its key could be exposed.